**`passthrough` user profile ID: every request or none**

A `passthrough` user profile ID follows an all-or-nothing rule on a message thread, the Claude API beta that stores a conversation between turns. If the create request carries one, each continue request carries the identical ID, and if it carries none, the continue requests don't either. Adding, changing or omitting it makes the continue request return a 404 with the code `thread_not_found`. When the difference was accidental, put the right ID back and retry the continue request. Replaying the full conversation instead can lose earlier thinking blocks.